**Q: I was told Claude Models on Google Cloud (Anthropic managed) has everything the first-party Claude API has, so I'm planning on MCP tunnels. Safe assumption?**

Not for this feature. MCP tunnels are not supported on Claude Models on Google Cloud (Anthropic managed). What you heard is close to the general rule: this Anthropic-operated platform follows the first-party Claude API for feature availability. The rule has named exceptions, though, and MCP tunnels are one of them.

The status is a definite no, unlike features such as Managed Agents webhooks, which are only unconfirmed on this platform and worth testing. If your design depends on MCP tunnels, use a different approach on this platform or run that part of the system somewhere that supports them.